**Zoom Team Chat: which endpoint sends a message, and which one lists them?**

Both use the same path, `/chat/users/{userId}/messages`, and the HTTP method decides the action. In the Zoom Team Chat API, POST sends a chat message (operation ID `sendaChatMessage`) and GET lists the user's chat messages (operation ID `getChatMessages`).

```
POST https://api.zoom.us/v2/chat/users/{userId}/messages
GET  https://api.zoom.us/v2/chat/users/{userId}/messages
```

The send operation's ID is spelled `sendaChatMessage`, with a lowercase "a" after "send". Both operations belong to the Chat Messages tag in the endpoint inventory of the Zoom plugin (`team-chat.md` in anthropics/knowledge-work-plugins), which mirrors the official Zoom API Hub OpenAPI document.